**Q: Mid-review, can I switch my Linked billing app's homepage to a fresh domain and verify it on the spot?**

No, wait for the review to end. While a Linked billing app (Claude Platform OAuth beta) has the status **In review**, its homepage and every redirect URI that isn't local must already be on domains that your organization has proven. Otherwise, the Claude Console refuses the edit and doesn't offer a **Prove your domain** prompt. Local redirect URIs are those on `localhost`, `127.0.0.1`, or `[::1]`. An app in testing is handled more loosely: the Console checks it for proven domains only at the moment you publish.